# Troubleshooting: `truncated: true` after a quiet period (MCP Events)

**Applies to:** clients and servers that implement the MCP Events extension, as accepted in SEP-3415 (created 2026-10-05, Final). The current MCP specification governs later changes.

**Symptom.** A subscription received no events for a long time. On resuming, the client sees `truncated: true`, the signal that events were skipped, although nothing happened upstream.

**Cause.** The cursor is the opaque value that a client uses to resume. If it only moved when an event arrived, a long silence would leave the client holding a cursor older than the upstream's retention window. The result is a spurious gap signal.

**What to check.** The extension advances the cursor during quiet periods, using messages that are already sent, so no traffic is added. Confirm that the server sends the fresh cursor and that the client keeps it.

| Delivery mode | Where the cursor arrives while nothing happens |
| - | - |
| Push (`events/stream`) | The heartbeat |
| Webhook (`events/subscribe`) | The refresh response |
| Poll (`events/poll`) | The result, even when it is empty |

For push, a likely place to look is heartbeat handling that only notes that the stream is alive. The heartbeat has two jobs, liveness and cursor advancement. Cursor advancement is the one specific to Events, and the SEP notes that liveness may move to the core protocol.

**Related question: limiting what is replayed.** A client can bound replay with `maxAgeMs`, a time floor, and with nothing else. No "newest N" option exists. Counting backward needs a seek that many upstreams cannot do cheaply, and a count is ambiguous about which end it starts from. Starting at a time is universal across replayable systems, including Kinesis `AT_TIMESTAMP`, JetStream `by_start_time` and Kafka `offsetsForTimes`.